**Q: I've been told that to know when a child thread starts or stops in Managed Agents, I have to watch every child's stream individually. Is that right?**

Not for status changes. In Managed Agents sessions (beta), the thread status events are emitted on the thread's own stream, and for child threads they are also cross-posted to the primary stream. This covers all four types: `session.thread_status_running`, `session.thread_status_idle`, `session.thread_status_terminated` and `session.thread_status_rescheduled`. A client watching the primary stream therefore sees child threads begin executing, yield, retry and terminate. Use `session_thread_id`, the thread's public `sthr_` ID, to tell which thread an event is about, and `agent_name` to identify its agent. If you also watch a child's own stream, its status events appear there too.